**`ant` commands work after `ant auth login`, but my Python SDK calls to the Claude API get a 401. Fix?**

One cause is that the SDK is looking in a different config folder from the one the `ant` CLI used. A miss of that kind surfaces as a 401 or a credential error. It happens on Linux and macOS with `XDG_CONFIG_HOME` set (Python, Java, Ruby and PHP SDKs), and on Windows with the PHP SDK before 1.11.0.

Find the folder `ant` is using, then name it explicitly in the environment where your code runs:

```sh
ant auth status    # note the "Config dir" value
export ANTHROPIC_CONFIG_DIR="<Config dir from ant auth status>"
```

With `ANTHROPIC_CONFIG_DIR` set to that path, the SDK reads the directory holding your login.